**Worked example: enabling Claude Code Review where GitHub is already linked**

Priya holds the Claude Ship Admin permission in her company's Claude organization. That permission, like the Owner role, lets her turn on Code Review, Claude's review of GitHub pull requests, and change its settings. She begins by confirming that the organization qualifies for Code Review.

She opens `claude.ai/admin-settings/claude-ship#code-review`, the **Organization settings > Claude Ship** page, and flips the switch under **Review**. The **Turn on Code review** dialog appears and she clicks **Turn on**. Nothing else opens. That is the expected result here: a colleague linked the Claude GitHub App earlier, and when the app is already linked or repositories are already added, Code Review is on after that single confirmation.

Priya next adds two repositories, `web` and `billing`, both of which her connected GitHub account can write to. Each one starts out reviewing after every push, the setting that runs the most reviews. She leaves `web` as it is. Because `billing` has heavy traffic, she changes it to **Manual (@claude review)** to run fewer.

To verify, she opens a test pull request in each repository, both ready for review. In `web`, a check run named **Claude Code Review** appears within a few minutes. In `billing`, the Manual setting means the review waits for a request, so she posts a comment on the pull request to start the first one:

```
@claude review
```